Dozens of landlords share a property-management app whose assistant builds rent reports through shell commands. One landlord reports a garbled spreadsheet. The command history lists timestamps and commands from everyone at once, and support can't tell which lines produced that file.

The app uses the Claude API's bash tool (`bash_20250124`): Claude names a command in a `tool_use` block, the application runs it, and the output goes back in a `tool_result` block whose `tool_use_id` equals the `id` of that request, a value like `toolu_01A09q90qw90lq917835lq9`.

Audit records for these commands should include whatever ties them to the originating request in the application. Two useful examples are the end user and the `tool_use_id`. With both written alongside the command and its output, support can filter by landlord and match each line to the exact tool call in the conversation.